When a user resumes a paused job in a home-renovation estimator, the app rebuilds Claude's unfinished turn from a database that saved only text and tool calls. Resumed jobs on Claude Opus 4.5 come back with no reasoning, though the request still asks for it.

The cause is the turn structure of extended thinking, the deprecated Claude API setting that uses `budget_tokens`. The final assistant turn in a request has to begin with a thinking block. When it doesn't, the API serves the request with thinking off. The app should store the thinking block and send it back at the start of that turn.

Prefill has the same result. Claude thinks at the start of each assistant turn that isn't prefilled, so writing the first words of the response yourself turns thinking off on models that accept prefill.